**Our Claude API bill jumped and my manager wants to know why. Where can I see what we spent and which key was responsible?**

Open the Usage and Cost tabs in the Developer Console, Anthropic's web interface for the Claude API. Added on June 27, 2024, they show API usage and billing broken down by dollar amount, token count, and API key. That covers both parts of your manager's question: the dollar and token figures show how much was consumed, and the key breakdown shows where it came from. Since December 4, 2024, the Usage and Cost pages have also let you group by API key.